**Recording which requested CAD parameters worked**

After each parameter named by the engineer has been tested for whether changing it regenerates dependent geometry, the outcome has to be written down. There are two possible results: the parameter is confirmed as driving, or it was asked for and turned out not to drive anything. In the design-space-explore skill of Anthropic's Claude for Manufacturing plugin, the first result is stored as `driving_parameters` and the second as `requested_not_driving`, on a block named `parametric_check`.